`com.example.mcp/` contains the label `mcp` and is still not a reserved prefix, while `com.mcp.tools/` is reserved. Position explains the difference: the second dot-separated label is `example` in the first case and `mcp` in the other. `dev.mcp/`, `io.modelcontextprotocol/` and `org.modelcontextprotocol.api/` are taken for the same reason. This is the reserved-prefix rule for keys in `_meta`, the metadata field of the Model Context Protocol (MCP) 2026-07-28, which sets aside for MCP any prefix with `mcp` or `modelcontextprotocol` in second place.